**A second result for one call is rejected**

An app may send a second result for a tool call, or mark a result as still in progress, and get a 400 error from the Claude Messages API. Check which tool the call used. Both patterns are permitted only if the request itself defines that tool as a custom tool. The error states the rule directly: "a `tool_result` can set `status: "running"`, or follow an earlier result of the same call, only when the call's tool is a custom tool that the request defines."